**A few seconds matter before deleting a Managed Agents session**

A few seconds can pass between a Claude Managed Agents (beta) session going idle and its newest output becoming visible. This applies to a file that the agent wrote at the end of its last turn. Deleting during that gap means the file was never downloaded, and it can't be recovered, because deletion permanently wipes the session's filesystem and everything the session produced in it. The place to verify is the session's file list: compare it with the files you expect, download them, and only then delete.